**Where AgentCore Gateways replace server URLs**

An agent definition written for the Claude API identifies each Model Context Protocol (MCP) server by a URL and gets `always_ask` as the default permission policy of its MCP toolset. Neither assumption carries over to every platform. On one of them, AgentCore Gateways are used instead of server URLs, and a different default permission policy applies. That platform is Amazon Bedrock, where Claude Managed Agents is offered in beta.